A 400 response from the Claude API's beta Get Artifact Activity endpoint can come from filtering on a dimension that the endpoint does not support. Daily artifact activity at `GET /v1/organizations/analytics/artifacts` can be narrowed by MIME type, sharing status, product, RBAC group or member. In `filter[]` strings of the form `dimension:value`, those five are named `artifact_type`, `is_shared`, `product`, `rbac_group_id` and `user_id`.

```text
filter[]=artifact_type:text/markdown
```